Claude's FedRAMP High and IL2 authorization on Google Cloud's Vertex AI, announced by Anthropic on April 2, 2025, covers the Federal Risk and Authorization Management Program's High level and DoD Impact Level 2. Anthropic said it let federal agencies build AI applications and workflows while maintaining compliance with stringent security standards. The company also said agencies could support digital transformation initiatives with frontier AI capabilities.